**Does changing Claude models avoid the weekly cap?**

Moving from one Claude model to another does not take you outside the allowance that resets once a week on paid plans, because that allowance covers every model. These are Claude's weekly limits. Anyone using Fable should know about one more: on some plans, Fable has its own separate weekly limit in addition to the weekly limits that span all models.